**Last I knew, Claude Desktop ignored the SSH allowlist on the laptop once it had pulled settings from the admin console. Still true?**

That describes versions before v3.1623.0. On those, `sshHostAllowlist`, `disableDesktopLocalSessions`, and `disableSshSavedPasswords` by default apply from server-managed settings alone once Desktop has fetched them. If you support those versions, set each key in server-managed settings too.

Claude Desktop v3.1623.0 or later reads all three keys from both places: server-managed settings, and Claude Code's MDM policy or managed settings file on the computer. The keys respectively restrict which hosts SSH sessions can use, turn off Code sessions that run on the device, and turn off saved SSH passwords. Users on a third-party provider, who don't sign in with a Claude account, are covered by separate guidance for Claude Desktop on 3P.